After several rounds of edits, the eval cases that a developer has been reading now pass. Is the Claude-powered app better? That evidence alone does not answer the question, because the edits were shaped by those very cases, and scoring on the cases that were tuned on invites self-deception. Eval hill-climbing, the iterative workflow behind `/claude-api hillclimb`, treats such improvement as process. The figure it accepts as the final result is how far the test-set score moved from where the app began, called the test-set delta versus the starting point.